**Getting performance figures from Merchant Center**

Questions about how many clicks and impressions products receive, about price benchmarks and price suggestions, or about which products and brands are best sellers are questions of Google Merchant Center performance. Claude users with the Google Merchant Center by Markifact plugin have a skill that reports on these topics by way of Markifact, and it is named google-merchant-center-reports.